**Charts, diagrams, and question forms in Claude Desktop on 3P**

From version 19.9903.0 of Claude Desktop on third-party (3P), a conversation can contain charts, diagrams, and question forms that Claude draws, and the user sees no approval prompt first. The app itself serves the frame that holds each drawing. An administrator might expect `disableNonessentialServices`, the key that blocks icon, artifact-preview, and MCP App widget fetches, to remove them, but drawings keep working under it. Removing them takes an entry in `disabledBuiltinTools` in managed configuration: `mcp__visualize__show_widget`.